# Code review: a request body for Create a Vault

A teammate submitted this JSON body for `POST /v1/vaults`, the Claude API endpoint that creates a vault (a credential store for agents) in the Managed Agents beta:

```json
{
  "display_name": "",
  "metadata": {
    "environment": "production",
    "tier": 2
  }
}
```

**Comment 1: `display_name` is empty.** The parameter is required, and it must hold a string of at least 1 and at most 255 characters. Give the vault a name that a person can read.

**Comment 2: `tier` is a number.** The `metadata` parameter is a map of strings, so the value belongs in quotation marks as `"2"`.

**Comment 3: watch the `metadata` limits as tags are added.** A vault takes a maximum of 16 pairs. Each key can be up to 64 characters long and each value up to 512 characters. Within those limits the contents are arbitrary. The parameter itself is optional and can be dropped when there is nothing to attach.

The corrected body:

```json
{
  "display_name": "Example vault",
  "metadata": {
    "environment": "production",
    "tier": "2"
  }
}
```

**Comment 4: version, beta and workspace settings are headers.** The teammate asked whether these could be added to the body. The body has only the two parameters above. The endpoint accepts three optional headers for these settings: `anthropic-version`, a string; `anthropic-beta`, an array of AnthropicBeta values; and `anthropic-workspace-id`, a string.